Pods created by `cma-sandboxes`, Anthropic's Helm chart for running one Claude Managed Agents (beta) sandbox per session on Kubernetes, use the `ant` CLI worker. That setup comes with one supported feature and one gap worth knowing before you deploy. Memory stores are supported, and they use the default sync settings. Custom tools are not supported in these pods.